Adding or removing a real estate record through Claude maps to named tools in one marketplace plugin. A new contact corresponds to `create_contact`, a new user to `create_user`, a new buyer offer to `create_buyer_offer`, and a new transaction to `create_transaction` or `create_incoming_transaction`. Removal is covered by `delete_contact`, `delete_buyer_offer` and `delete_transaction`. These tools are among those listed for the BoldTrail BackOffice plugin on claude.com.